An internal access dashboard at an engineering firm lists each team's group in its Claude organization and the roles attached to it. After the IT developer upgrades to Claude API version `2026-10-21`, the roles column is blank and role labels read "undefined."

The dashboard reads from the Admin API's RBAC (role-based access control) groups and roles, and version `2026-10-21` dropped one field from each:

| Object | No longer returned | Read instead |
|---|---|---|
| RBAC group | `roles` | `role_ids` |
| RBAC role | `name` | `display_name` |

The blank column came from looking for `roles` on groups, and the missing labels came from looking for `name` on roles. With the header `anthropic-version: 2026-10-21`, the developer points the roles column at each group's `role_ids` and takes each label from the role's `display_name`. Test fixtures that still contain the old fields need the same two edits.